**Retry buttons, regeneration and tool-use continuations**

Retry buttons, message regeneration and tool-use continuations are features that often construct their own API requests instead of reusing an application's main request code. In an app built on Claude Fable 5, each of them can silently leave out the fallback configuration, the per-call setting that moves a classifier-blocked request to Opus 4.8. Audit every code path that builds a request, and set the fallback explicitly at every entry point.